A whole family of browser or computer actions can be declared in the Claude Messages API with one entry in `tools[]`, and that entry has no `name` field. If some members of the family are disabled through `configs`, they are absent from the schema of the tool served to the model. The entry for the browser family is `BrowserToolset20260801`, and the one for the computer family is `ComputerToolset20260801`.